**I've been reading up on MCP history and I'm curious: sampling has been around a while, so why were clients slow to support it?**

SEP-1577, a Model Context Protocol proposal created on 2025-09-30, offered a partial explanation. Sampling, which lets a server request completions through the client, arrived in the November 2024 MCP spec. According to the proposal, context inclusion, controlled by the `includeContext` param of `sampling/createMessage`, was ambiguously defined, and that made a full implementation of sampling particularly tricky. The proposal said this ambiguity, together with other precautions that sampling needs and that SEP-1577 left untouched, may have contributed to low adoption in clients. Note the hedge: it named a possible factor and did not claim a proven cause.